A record shop's listing tool checks the agent session's status every so often and files the album description once it reads `idle`. Several listings have gone live with the condition notes missing.

In Claude Managed Agents, a session status of `idle` alone doesn't mean the turn is over. A session also goes idle while it waits on the client, for instance for a decision on a tool call. The deciding detail is the `stop_reason` of the latest `session.status_idle` event. A type of `requires_action` means the turn is still open, and any other type means the client can stop. This TypeScript finds the latest one in the event history:

```ts
let latestStopType: string | undefined
for await (const event of client.beta.sessions.events.list(session.id)) {
  if (event.type === 'session.status_idle') latestStopType = event.stop_reason.type
}
```

The tool consults `latestStopType` when the status is `idle`. A `session.status_terminated` event also ends the wait.